The `zoom-apps-sdk` skill is a reference skill in the partner-built Zoom plugin, which lives in Anthropic's knowledge-work-plugins repository on GitHub. It covers web apps that run inside Zoom meetings, webinars, the main Zoom client, or Zoom Phone. Its frontmatter sets `user-invocable: false`. The skill asks to be reached second: it says to prefer `choose-zoom-approach` first, and then to route to `zoom-apps-sdk` for the Layers API, Collaborate Mode, in-client OAuth, and runtime constraints.

```yaml
name: zoom-apps-sdk
user-invocable: false
```